**Q: I sent `"BILL"` as the entity type to TRES's `matchApAr` and got `Invalid entity_type`. What does this mutation expect?**

It expects lowercase. According to the `tres-invoice-bill-matching` skill in the TRES Finance plugin for Claude Code, `entityType` must be `"invoice"` or `"bill"`, and uppercase values are rejected with `Invalid entity_type`. The skill uses this mutation to link a ledger sub-transaction to an ERP invoice or bill:

```graphql
mutation Match($entityType: String!, $matches: [SubTxMatchInput]!) {
  matchApAr(entityType: $entityType, matches: $matches) {
    results { subTxId entityId depositAccountId }
  }
}
```

`matches` is a list of `SubTxMatchInput`. In each item, `subTxId` is a string (for example `"4548595830"`) and `depositAccountId` is an integer, the ID of the ERP integration account. The mutation returns `subTxId`, `entityId` and `depositAccountId` under `results`.